Calling an issue urgent is ambiguous unless a deadline comes with it. To avoid that ambiguity, a support team escalating a problem should do two things: set a deadline, and communicate it. This recommendation appears among the best practices of the customer-escalation skill, which Anthropic distributes in the customer-support plugin of its knowledge-work-plugins repository on GitHub.